Examples that vary too little can lead Claude to pick up patterns the developer never intended. To avoid this on current Claude models (Claude Haiku 4.5 and Claude 4.6 and later models among them), vary the examples in the prompt and include edge cases. Keep each one close to the real task that the application handles, too. In guidance on few-shot prompting, where a few examples steer the output, the varied set is called diverse and the close match to the use case is called relevant.